**Allow users to access any third-party apps** is the value of the **Unconfigured third-party apps** setting to check for Claude Models on Google Cloud (Anthropic managed), because Google treats the Claude Console as a third-party app. With any other value, Google can block people in place of showing its consent screen, and they can't use the Claude Console until an administrator allows it. Your Google Workspace or Cloud Identity administrator controls the setting in the Google Admin console at **Security > Access and data control > API controls > Settings**. An administrator who restricts Google services might have to allow the app too.